A book-club app sorts meeting transcripts under three discussion headings, and a fourth heading has appeared in its archive. The developer searches the saved responses for a failure flag that would single out the odd records and finds none.

The app calls Claude Fable 5 with structured outputs, which constrains a response to a JSON schema on Claude Platform:

```json
{
  "type": "string",
  "enum": ["Conversation Topic 1", "Conversation Topic 2", "Conversation topic 3"]
}
```

The stray heading is `"Conversation Topic 3"`, with a capital "T" that the enum's third value lacks. Claude 5.5 and earlier models might return a value that differs from the schema only in capitalization, typically in the first letter of a word following a space. Such a response completes normally, with no error and no special `stop_reason`, so its status gives no hint. The app has to handle the value itself by comparing it with the enum case-insensitively.